A client of Claude Managed Agents (beta, Claude API) may meet a new error code that it doesn't recognize in a `session.error` event. Two fields are enough to handle that case: `retry_status`, which states the client's next step as `retrying`, `exhausted` or `terminal`, and `message`, the human-readable description. For failures during session execution that are unknown or unexpected, the event uses a fallback variant whose type is `unknown_error`.